**The two fallbacks in `rerank_results`**

`rerank_results`, the Python function that has Claude reorder search results in the Claude Cookbook's "Retrieval augmented generation" guide (July 2, 2024), includes two fallbacks. When no valid indices are parsed from the reply, it uses the top `k` documents in their original order. When any exception occurs, it prints the error and returns the first `k` results without reranking.

```python
try:
    ...
    if len(relevant_indices) == 0:
        relevant_indices = list(range(min(k, len(results))))
    ...
except Exception as e:
    print(f"An error occurred during reranking: {str(e)}")
    return results[:k]
```